**Pagination and caching fields in `skills/get` results**

`skills/get`, the MCP method that returns one Agent Skill's entry by URI, produces a result with no pagination cursor, since a single entry is not a list. SEP-2640 (Skills Extension, created 2026-04-23, status Final) leaves one question about this result undecided: whether it should also include `ttlMs` and `cacheScope`, the base protocol's caching attributes from SEP-2549, which `resources/read` results carry. The current MCP specification is authoritative for changes made after finalization.